**`bash` plus a credential on an agent that reads tickets**

`bash` runs any command in the Claude Managed Agents (beta) sandbox, including requests to allowed hosts. On an agent that reads tickets, emails or uploads, pairing it with a credential lets outside text ask for commands that use that credential. The preferred fix is to remove `bash` and supply a custom tool that does one thing, run by your application. Some agents cannot work without a shell; for those, set the `always_ask` permission policy on `bash` so that each call is approved before it runs.